**For our CI smoke test of Claude's between-tool notes, which model can I hard-code so that the test passes on any cloud?**

Hard-code Claude Opus 5.5 or Claude Sonnet 5.5. Both support progress updates, the short notes that Claude writes between tool calls, in beta on every platform that offers the feature through the Messages API.

Two platforms narrow the choice to that pair. Microsoft Foundry (hosted on Azure) has just one more model, Claude Sonnet 5.6. Amazon Bedrock, as distinct from Amazon Bedrock (bedrock-runtime), has three more: Claude Fable 5.1, Claude Mythos 5.1 and Claude Fable 5. Those extras don't overlap, so no third model appears on both platforms. The test still has to set `thinking.display` to `"updates"` and send the `thinking-display-updates-2026-08-18` beta.